Risk management ahead of binary events is one of three topics that connect a week's calendar to a team's holdings. The other two are the events that could move specific positions and any recommended pre-positioning. All three appear under "Position Implications" in the weekly preview of `catalyst-calendar`, an equity-research skill in anthropics/financial-services, the Anthropic repository whose README says every output is staged for human sign-off.